**Running a Managed Agents session with a user's token hidden from the agent**

An agent can act with a user's credential without ever seeing the token. In Claude Managed Agents the agent definition names only the Model Context Protocol (MCP) server, and the link to a credential is made when the session is created. From then on the API finds, for each tool call, the stored credential whose server URL matches. The Python SDK argument that makes this link to the user's vault is `vault_ids`:

```python
session = client.beta.sessions.create(
    environment_id=env.id,
    agent={"type": "agent", "id": agent.id, "version": agent.version},
    vault_ids=[vault.id],
    title="Operate demo",
)
print(f"session: {session.id}")
```